"Cloud spend increased $1.2M (18%)." only repeats a number, whereas "Cloud spend up $1.2M on incremental GPU reservations for the May launch" names the activity that caused the change. This illustrative pair shows the one-sentence, why-not-what explanation that Claude is asked to write for each flagged line. The variance-commentary skill in Anthropic's anthropics/financial-services repository calls that sentence the Driver.